Claude Opus 4.6 can overtrigger on tools, meaning it calls them more than needed, when prompts push too hard. Three adjustments address this:

* Swap a blanket default such as "Default to using [tool]" for targeted guidance: "Use [tool] when it would enhance your understanding of the problem."
* Delete over-prompting such as "If in doubt, use [tool]." Tools that undertriggered on previous models are likely to trigger appropriately now.
* As a fallback, lower the `effort` setting if the model is still overly aggressive.